# Worked Example: From a Received Takedown to a Counter-Notice

Suppose a brand protection manager who is not a lawyer receives a DMCA takedown notice about a video, and the video has been removed. The manager uses the takedown skill from the ip-legal plugin in Anthropic's anthropics/claude-for-legal repository and points it at the saved notice:

```
/ip-legal:takedown --respond ~/Downloads/youtube-takedown-notice.pdf
```

In `--respond` mode the skill directs Claude to read the notice and assess five things: license, fair use, defects, the host's §512(g) compliance and the sender's credibility. Claude then lays out four options, which are comply, counter, engage and ignore. It recommends one and writes a triage memo.

Assume the memo recommends a counter-notice, the sworn statement that puts content back. The skill chains that recommendation into its counter mode, but not automatically. The memo has to be reviewed first, and the decision to counter has to be made deliberately. Only then does the work continue:

```
/ip-legal:takedown --counter
```

Counter mode opens by confirming what the skill calls the predicate, which has four parts. The content was taken down in response to a §512 notice, there is a good-faith belief of mistake or misidentification, the user is ready for the federal-jurisdiction admission, and an attorney is in the loop. After that, Claude drafts the §512(g)(3) counter-notice and runs the loud gate, a checkpoint that covers the federal-jurisdiction admission and the perjury statement, before writing output.

Because the manager is not a lawyer, the skill supplies a one-page brief for a conversation with an attorney before that gate clears. The skill treats this brief as particularly important for counter-notices, which it calls the step before litigation.